**Capturing one rectangle of the screen**

Four numbers, ordered (x0, y0, x1, y1), define the rectangle to capture when only part of the screen is needed from Claude's computer toolset in the beta Messages API. The array must have no more and no fewer than four entries, and the values refer to the full-screenshot coordinate space rather than to physical display pixels. They go in the `region` field of `BetaComputerZoomInput`, the input type for the `zoom` tool.

```json
{
  "type": "tool_use",
  "id": "example_id",
  "input": { "region": [0, 0, 320, 240] },
  "name": "zoom",
  "toolset_name": "computer"
}
```